During code review, a tech lead at an online cooking school notices that a contractor pasted the private Zoom credential straight into the mobile app to save building a server. She wants a clear standard to point to when she rejects the change.

The Flutter setup guide in the Zoom plugin, a partner-built Claude plugin in Anthropic's knowledge-work-plugins GitHub repository, sets a security baseline of three rules for Zoom Video SDK apps. First, never embed the SDK secret in the app bundle, the package that ships to devices. Second, issue short-lived session tokens server-side. Third, validate all session join parameters before the SDK call.

The contractor's shortcut breaks the first rule. The repair is to remove the secret from the app and have a backend issue the tokens; the guide already lists a backend service for Video SDK JWT (JSON Web Token) generation as a core prerequisite.